Maya wrote a careful scoring rubric for her bike-repair assistant, which uses Claude to diagnose problems such as a skipping chain. It says what a helpful diagnosis contains, yet she still has no number for how well the assistant performs.

The rubric covers only one third of an eval, a repeatable measurement of whether a Claude app works. An eval has three parts: a set of input examples, a way to run the app against each input, and a way to grade each output. Maya has thought about grading. She still needs the inputs, such as real rider complaints about brakes and gears, and a runner that feeds each complaint to the assistant so there is an output to grade. The runner is usually a plain Python script. The `/claude-api build-eval` command works through these pieces and asks her to approve the inputs and the grading method.